**`metadata` on a Managed Agents session**

`metadata` is an object field on a Claude Managed Agents session that holds key-value pairs provided by the user. It is limited to a maximum of 8 keys. The API returns it among the session object's key fields, and it is one of the fields that a session update is allowed to override after the session has been created.